A slide deck, a document, a design, an animation, or a self-updating dashboard can all be produced and shared without leaving a conversation with Claude. The name for these outputs is artifacts. Availability is not identical for everyone, because the user's plan determines what can be made and what can be shared with others.